**My Go job pairs the first Claude batch result with the first input, the second with the second, and so on. Some answers are landing on the wrong records. What's going on?**

Your code relies on an ordering that doesn't exist. Results from the Claude Message Batches API arrive in any order, so position tells you nothing about which request produced a result. Use the custom ID, the label that you attach to each request when creating the batch. In the Anthropic Go SDK it is the `CustomID` field, and it comes back on every result:

```go
for stream.Next() {
    result := stream.Current()
    fmt.Println(result.CustomID)
}
```

Here `stream` is the value returned by `client.Messages.Batches.ResultsStreaming`. Keep a map from `CustomID` to your record and look each result up in it.